A support engineer at a software vendor is reading an error that a colleague got from the Claude API while working with the company's registered buckets. The error mentions capacity, and she wants to know which part of the request it points to.

In the Claude API's External Storage beta, where External Storage is a bucket registered from the organization's own cloud account, this error's details come in a `BetaStorageCapacityReachedErrorDetails` object. It has two members. The first is `error_code: "storage_capacity_reached"`, which identifies the error. The second is `field`, a string that names the request field at fault.

Some details objects in this beta, such as `BetaStorageAttachLimitReachedErrorDetails`, carry only an `error_code`. This one adds `field`, so she reads that string and looks at the matching part of her colleague's request.